**So if the ai-governance-legal onboarding turns up AI nobody approved, it goes into the registry along with everything else?**

Yes. The plugin's cold-start-interview skill adds any shadow AI it surfaces, meaning AI in use beyond the approved tools, to the use case registry with this marker:

```
[UNDOCUMENTED — NEEDS TRIAGE]
```

The triage skill then picks those entries up. The skill's reasoning is that a registry calibrated only to formal deployments, while unapproved tools run in the shadows, is "a registry that lies."

The same part of the interview handles companies that both build and deploy AI. It establishes which side is the larger governance surface area for now and goes deep on that side first.